**Troubleshooting `ccr_agent_updated` activities**

The Compliance API feed (`GET /v1/compliance/activities`) logs `ccr_agent_updated` when a Claude Code agent's configuration is updated. Start any investigation with `agent_id`, which identifies the agent, and `updated_fields`, which lists the configuration fields in the update ("system_prompt_addendum" or "display_name", for instance).

*The only updated field is "is_virtual", and nobody edited a setting.* An auto-provisioned agent was promoted to a configured one by its first administrator action. Either an update request targeted the agent or someone bound an agent proxy profile to it. The promotion is a durable state change even with no other field supplied.

*`guest_policy` is "allow", yet the agent has limited access in a Slack Connect channel.* This field is the agent's response policy for channels with guest users and for Slack Connect channels shared with other organizations. In Slack Connect channels, "allow" gives at most "channel" access, where the agent responds using only that channel's own content and configuration. The remaining values are "restrict" and "default", the latter meaning the agent-specific policy was removed and the surrounding default is inherited.

*`delegation_result_policy` was set but has no effect.* Check the plan, because the setting takes effect only on Enterprise. It governs review of Claude Tag tasks that use a member's personal connectors, and owners set it for the whole organization on the organization-level agent. "choice" lets each member choose, "review" has members review every result, "direct" means reviewing every result is not offered, and "default" shows that the agent's own value was removed.

*A policy field is missing.* `guest_policy` appears only when the update changed it, and `delegation_result_policy` only when the update included it.